**`TokenBucket(capacity, refillPerSec)`**

`TokenBucket` is the rate limiter in the Zoom plugin's distributed meeting fallback reference. It starts full, with `tokens` equal to `capacity`, and refills by elapsed seconds times `refillPerSec`, never beyond `capacity`. Its `take()` method consumes one token when at least one is available and otherwise checks again every 100 ms.

```ts
async take() {
  while (true) {
    const now = Date.now();
    const elapsedSec = (now - this.lastRefill) / 1000;
    this.tokens = Math.min(this.capacity, this.tokens + elapsedSec * this.refillPerSec);
    this.lastRefill = now;
    if (this.tokens >= 1) {
      this.tokens -= 1;
      return;
    }
    await sleep(100);
  }
}
```